**On-call runbook: the compaction success rate dropped**

*Service:* a worker that calls on-demand compaction (Claude API, beta `compact-2026-09-04`), which summarizes an earlier request's messages into a signed `compaction` block.

**Step 1. Confirm what the dashboard counts.** HTTP status cannot measure success, because both outcomes of an accepted request are 200. A summary exists only when `stop_reason` is `"compaction"`, and the block is then the sole content. Otherwise `content` is empty and `stop_reason` is the one that ended the summarization call.

**Step 2. Group the empty responses by stop reason.**

| `stop_reason` | Meaning |
|---|---|
| `max_tokens` | The summary was cut off |
| `model_context_window_exceeded` | The summarization prompt had no room |
| `end_turn` | The call ended with no text |
| `refusal` | The call ended in a refusal |
| `tool_use` | The call ended on a tool call |

Resend with more room or with fewer messages, as the reason suggests. The conversation can also proceed with no summary.

**Step 3. If `max_tokens` dominates, check recent configuration changes.** The recommended floor is 16,000. A deployment that streams at `xhigh` effort should allow 64,000, and one that streams at `max` effort should allow the model's full output limit. A rollout that raised effort and left the old ceiling in place is worth ruling out.

**Step 4. Examine rejections separately.** A rejected request is a different problem from an empty 200. One cause is timing: when the last assistant turn in `messages` has called a tool and the result has not been supplied, the API refuses to compact. Send the tool results first, and then request compaction using the messages of the request that included them.